Tom expects his client to ask, "How did we do, and why?" He wants the numbers laid out before the question comes. The Portfolio Review part of the prep document from the `/pre-meeting` skill in Anthropic's Claude for Financial Advisors plugin is built for it.

A table compares the household with a blended benchmark, with a +/- row, over QTD (quarter to date), YTD (year to date), 1-year, 3-year and since inception. It is labeled net of fees or gross of fees, as the platform reports it. Top contributors and top detractors follow. Holdings are listed by account with market value and share of the account. An allocation table shows target, current and drift for each asset class. Cash and flows give the cash percentage and large deposits or withdrawals, and gains show unrealized gain or loss by account and realized gain or loss for the period.